**My dashboard still shows Bundles attached to Slack channels that were removed from Claude Tag. I clear them on every `unbound` event, so what's missing?**

You're missing `ccr_agent_deleted`. Removing a channel from Claude Tag also detaches its Bundles, but the Activity Feed records no event for each Bundle. A dashboard that listens only for `ccr_agent_proxy_profile_unbound` never sees those detachments.

Treat `ccr_agent_deleted` as detaching them all. Take the agent ID from its `agent_id` field and clear every attachment you stored for that ID, which `ccr_agent_proxy_profile_bound` gave you in `scope_id`. The rule applies whether the channel was removed in claude.ai or with the Claude Tag API, a beta for Claude Enterprise organizations.